**Claude suggested edits to my skill's instructions. How do I apply them, and what if it can't edit the skill?**

Stay in the chat where Claude made its suggestions and send:

```
Make those changes to the skill. Then show me the instructions.
```

A skill is the set of written instructions Claude opens when a job matches it, so read the revised instructions through once more when they appear. If you see anything you would still improve, tell Claude about it. Should Claude be unable to change the skill itself, ask it for a step-by-step guide to making the changes.